**A few people on our retail team are far ahead of everyone else with AI. Should they just sit through the same course as their colleagues?**

Not according to Anthropic's Enterprise AI Transformation Guide for Retail, which treats power users and champions as a separate audience with its own learning journey. The guide recommends deep technical training for them, covering advanced features and prompt engineering techniques for retail use cases. It also gives them a role beyond their own work: their journey includes serving as resources for their colleagues.